**Q: Why did `LegacyAPIResponse` stop showing up in my debugger after the `anthropic` Python 1.x upgrade? And is my streaming-response code next?**

In 0.x, `.with_raw_response` (the accessor that returns the HTTP response object, headers included) gave back `LegacyAPIResponse` on the sync and async clients alike. Version 1.x switches it to the classes that `.with_streaming_response` was already returning: `APIResponse` on sync clients and `AsyncAPIResponse` on async clients.

Your `.with_streaming_response` code is unchanged and needs no edits. The `.with_raw_response` call sites do, because this is a breaking change for them: `.text` becomes `.text()`, `.content` becomes `.read()`, and async clients await body reads such as `parse()`.